**Q: We push thousands of product listings through Claude. A single prompt rewrites the description, picks a category and suggests tags, and the results vary from listing to listing. How would you restructure this?**

Chain prompts. Prompt chaining means breaking a complex task into smaller, consistent subtasks and giving each subtask its own prompt. Because every prompt covers only one subtask, inconsistency errors go down across a scaled workflow like yours.

Your listing job already divides into three subtasks:

1. One prompt rewrites the description.
2. A second prompt picks the category.
3. A third prompt suggests tags.

Run each listing through those three prompts in place of the combined one. Expect fewer inconsistency errors from chaining, though it is a way to reduce them and not a promise that none remain.